# Design note: shell settings that Claude Code depends on

Several Claude Code failures in the terminal trace back to an environment variable. This note records which variable matters under which condition, so a shared shell setup includes only what each machine needs.

| Variable | Applies when | Symptom it addresses |
|---|---|---|
| `PATH` | Running on WSL with nvm | `claude` uses the Windows Node |
| `NODE_EXTRA_CA_CERTS` | The company injects its own certificate | `SELF_SIGNED_CERT_IN_CHAIN`, other TLS errors |
| `AWS_REGION` | Using Bedrock | "Could not load credentials" |
| `ANTHROPIC_VERTEX_PROJECT_ID`, `CLOUD_ML_REGION` | Using Vertex | "Could not load credentials" |

**WSL.** The Windows PATH leaks into WSL and overrides nvm. Prepending the Linux node in `~/.bashrc` corrects the order:

```bash
export PATH="$HOME/.nvm/versions/node/$(nvm current)/bin:$PATH"
```

**Corporate certificates.** Node has to be pointed at the company's CA bundle, and the line belongs in the shell profile so it persists:

```bash
export NODE_EXTRA_CA_CERTS=/path/to/company-ca.pem
```

**Cloud providers.** Claude Code reaches Bedrock and Vertex through the standard provider SDKs, which means credential problems are solved the way they are for any AWS or GCP CLI tool. Variables are only part of that check. For Bedrock, `aws sts get-caller-identity` has to work, and `AWS_REGION` has to name a region where the model is enabled. For Vertex, `gcloud auth application-default login` has to have been run, in addition to both `ANTHROPIC_VERTEX_PROJECT_ID` and `CLOUD_ML_REGION` being set.